**Q: Does it matter which channel I enable Claude's auto-replies in?**

Yes. In Claude Tag, untagged replies (answers Claude posts without anyone @-mentioning it) are useful when the channel is focused. The reason is that Claude has to judge, message by message, whether something is its work. When the whole channel is about one job, Claude can tell which messages belong to that job and which it should leave alone. A channel devoted to support questions, or to a single project, gives it that clear line. Pick a channel that holds one kind of work before you let Claude reply without a tag.